**Surely the automatic compaction is the recommended one?**

*I assumed the token-threshold version on the Claude API was the mature, standard option and that on-demand was the experimental extra. Correct?*

No, the recommendation runs the other way. Anthropic's advice is to use compaction on demand wherever it is available. Release status doesn't separate the two: compaction on demand and compaction at a token threshold are both in beta. What tips the choice is coverage, because compaction on demand handles more of the common use cases.

Both replace older turns with a summary that Claude writes on the server. The threshold kind remains the one to choose when you want the API to manage context inside ordinary requests. Availability is a real condition too: compaction on demand is not available with message threads.